The Messages API, the Claude Platform interface for prompting Claude models directly, is eligible for HIPAA readiness. Its HIPAA status is "Eligible", and the applicable endpoint is `/v1/messages`. This status is distinct from the API's zero data retention status, which is also eligible but carries restrictions for Covered Models.